Getting an access token for Zoom Server-to-Server OAuth takes three values: a client ID, a client secret and an account ID. According to the Zoom plugin's `build-zoom-rest-api-app` skill, `CLIENT_ID:CLIENT_SECRET` is base64-encoded and sent after `Authorization: Basic`, while the account ID travels in the body, under `Content-Type: application/x-www-form-urlencoded`.

```bash
curl -X POST "https://zoom.us/oauth/token" \
  -H "Authorization: Basic $(echo -n 'CLIENT_ID:CLIENT_SECRET' | base64)" \
  -H "Content-Type: application/x-www-form-urlencoded" \
  -d "grant_type=account_credentials&account_id=ACCOUNT_ID"
```

The grant type used is `account_credentials`, and the POST goes to `https://zoom.us/oauth/token`.